One kind of notification crashes the handler in a fitness coaching app, while the others succeed. The developer starts counting errors, afraid that some number of failures will make Claude Managed Agents cut her server off.

A count isn't what matters. Managed Agents webhooks disable an endpoint for failures when it fails continuously for a sustained period, so the trigger is duration. A single `2xx` response resets the window, which means one flaky event can't disable the endpoint while other deliveries succeed. If the server did fail without a break for long enough, `disabled_reason` would read:

```
auto-disabled after sustained delivery failures
```

That state is reversible from the Console, though events emitted while disabled are not replayed. She should still fix the crash: each failing event gets up to three attempts and is then dropped with no signal. Fetching the affected resources recovers their current state.